Hana leaves a long refactoring job running on her office computer and follows it from her phone on the train home. She wants to read Claude's answer while it is being written, so that she can see early whether it is heading in the right direction.

Remote Control in Claude Code fits this, since it brings a session's replies to a phone or browser. Claude Code 2.1.326, dated November 16, 2026, improved it so that replies stream to the phone or browser as they are written. The release named three kinds of session: those started with `claude remote-control`, Claude Desktop sessions and VS Code sessions.

For a terminal setup, Hana starts the session on her computer with:

```bash
claude remote-control
```

If she works in Claude Desktop or VS Code that day, replies from those sessions stream in the same way.